Oyelaran reviews access requests at a manufacturing firm. A colleague setting up Claude apps gateway asked for "Bedrock access," and Oyelaran sent the request back asking for the exact actions and how they would be attached.

In the AWS example deployment with Amazon Bedrock as the model upstream, the gateway's IAM role needs three actions:

```json
"Action": ["bedrock:InvokeModel", "bedrock:InvokeModelWithResponseStream", "bedrock:CountTokens"]
```

How the role reaches the container depends on the compute choice. On Amazon ECS with AWS Fargate, it is attached as the ECS task role. On Amazon EKS, it is bound through IAM Roles for Service Accounts (IRSA).

These permissions are scoped to Bedrock. If the firm later uses Claude Platform on AWS as the upstream, the IAM permissions differ and Oyelaran will need to review a different set.